**Newbie question: if I mock up a dashboard in Claude, am I right that Omni Analytics can turn it into something my colleagues can really use?**

That's right, according to Omni's listing in the Claude Marketplace. You can quickly build a dashboard in Claude as a prototype and then turn it into a live, interactive Omni app. Omni describes the result as governed and shareable, so it can be passed to colleagues and sits under Omni's governance. The app is not cut off from Claude afterward, because you can bring it back inline with Claude. Omni also says that dashboards and apps imported to Omni can be centrally managed.